A craft brewery's inventory agent runs on self-hosted Claude Managed Agents with Docker Compose, and its threads are nearing the 512 MiB of events that the server will read by default. The developer is writing a checklist for a quiet evening.

1. In `docker-compose.yml`, give the `cma-server` service a memory limit of 6 GiB or more. This raises the event read limit.
2. Let sessions go idle and let their sandboxes stop. Skipping the wait interrupts sessions or loses unsaved memories.
3. Open a terminal in which no `ANTHROPIC_`, `CMA_`, `SSL_CERT_`, or proxy variables are set.
4. With the same `COMPOSE_FILE` value or `-f` options that started the stack, recreate the container:

```bash
docker compose up -d --force-recreate cma-server
```

5. Run `docker compose ps cma-server` and confirm that it reports `healthy`.